The operator's setup for workload authorization grants, the beta per-agent OAuth token feature of self-hosted Claude Managed Agents, is done once for each MCP server. Step one is having the owners of the authorization server and the MCP server set up their servers to accept grants. Before you allow hosts, both must confirm that no port needed for grants has a service that trusts requests from your network. If either can't, stop; the documentation in your release's archive covers other ways to protect that service.